**Three CA-related items on a Claude Enterprise MCP tunnel, defined**

An MCP tunnel in Claude Enterprise carries requests from Anthropic to a proxy in an organization's network over a TLS session. Three items tied to its certificate authority (CA) are easy to confuse, and each has different rules.

**CA certificate.** This is what Anthropic checks against. Before sending requests to the proxy, Anthropic validates the proxy's server certificate against the organization's CA. Once a CA is added to the tunnel, it remains trusted until an Owner (the Owner or Primary Owner role) revokes that CA. Revoking the token that was used to add it does not remove the trust. For organizations with customer-managed encryption keys, the organization's key encrypts the CA certificates and tunnel names added while that key is active.

**TLS private keys.** The keys behind the CA and the server certificate stay with the organization, which protects them with its secrets-management controls. Replacing the server certificate and the CA in time is also the organization's work, whereas the validation described above is Anthropic's.

**Fingerprint.** Each install of the tunnel can print the fingerprint of its CA. During a check, the collected fingerprints are compared with **Certificates** on the tunnel's page in Organization settings > Tunnels. A host added to the tunnel uses its first host's CA. Certificate fingerprints are encrypted with Anthropic's key even when customer-managed keys are in use, and the same is true of token names and connector URLs.